# Skills in Claude Code: turning repetition into commands

A skill in Claude Code is a repeated workflow written down in a file named `SKILL.md`. The Claude Code team at Anthropic uses a simple threshold for deciding when to write one: anything you do more than once a day should become a skill. Each skill lives in its own folder and is checked into the repository so that the whole team shares it:

```
.claude/skills/<name>/SKILL.md
```

Older projects may keep their commands under `.claude/commands/`. That legacy path still works, but skills are the recommended approach.

The team offers three ideas as starting points. The first is a `/techdebt` command that runs at the end of every session and looks for duplicated code. The second is a command that syncs 7 days of Slack, GDrive, Asana and GitHub into one context dump. The third is a set of analytics-engineer agents that write dbt models, review code and test in dev.

Slash commands can also include inline Bash. This pre-computes information, such as the output of `git status`, without spending extra model calls to get it.

Some skills need no authoring because they ship with the CLI. `/simplify` is one of these bundled skills. It is appended to a prompt after making changes:

```
> hey claude make this code change then run /simplify
```

It then runs parallel agents over the changed code. In one pass they check four things: reuse, quality, efficiency and compliance with `CLAUDE.md`, the instruction file that a team keeps at its repo root.